**Q: I found a folder called `examples/run1-webshop` in Anthropic's oncall-kit repo. I thought the On-Call Kit was about CI, so why is there a web shop in it?**

The folder holds a complete, fictional setup run of the On-Call Kit, which puts Claude in a team's incident channel to post first-pass diagnoses. The run is for a channel called `#checkout-oncall` at a made-up web shop, and the files in the directory are the artifacts its setup phases produced. The choice of a payments/checkout on-call instead of CI is deliberate. It shows that the kit discovers a team's own failure classes rather than assuming the ones a CI on-call would have.